**Is there a flag I can give `ant` so that my session with our self-hosted Claude Managed Agents server renews itself? I'm a developer, not the admin.**

The setting lives on the server, so ask your administrator. Renewal depends on `login_scopes`, the list of scopes in the issuer entry for your identity provider. When that list includes `offline_access`, the `ant` CLI renews your token:

```yaml
login_scopes: [openid, cma-server.access, offline_access]
```

The first two scopes here are sample values, and your entry keeps whichever ones your provider needs.

Without `offline_access`, an expired token means that you sign in again yourself, from the top of the extracted archive:

```bash
./cma-server-admin login https://cma.example.com
```

Include the `-listen` flag again if your provider's redirect URI calls for one.